`prefix_diff.py`, a script in the Claude API's preserved-thinking migration workflow, compares each Messages API request your harness sent with the next one and reports edits to content that was already sent. On models with preserved thinking, such as Claude Fable 5.2 and Claude Haiku 5.5, an edit to `system`, `tools` or earlier messages invalidates the thinking blocks after it. The script is the primary detector of such drops because its only input is your own requests, so the shape of the response does not affect it. The API's response signals, such as `input_transformations`, then confirm and explain its findings.